Searching the codebase of a ferry operator for `mcp_servers` turns up only the Python service, although the PHP booking site and the Go timetable service define similar assistants. The developer suspects that the setting is missing there.

It may be present under another spelling, because the SDKs for Claude Managed Agents (beta) adapt agent field names to each language. The `mcp_servers` field, which lists MCP servers providing third-party capabilities, is `mcpServers` in Java and PHP, `McpServers` in C# and `MCPServers` in Go. The system prompt field `system` is `system_` in Ruby and `System` in C# and Go. C# and Go also capitalize `Name`, `Model`, `Tools`, `Skills`, `Multiagent`, `Description` and `Metadata`. The right searches here are `mcpServers` in the PHP code and `MCPServers` in the Go code.